**Q: I'm turning on server-side compaction for my Claude agent. If I pass my own summary prompt, it just gets added on top of Anthropic's default one, right?**

No. With server-side compaction (beta) on the Claude API, your prompt completely replaces the default summarization prompt, so whatever sections you write are the ones the summary will follow. Compaction means the API summarizes the conversation automatically once input tokens exceed a trigger threshold. You pass the custom prompt as the `instructions` parameter inside `context_management`. Here `COMPACT_PROMPT` is a string holding your prompt:

```python
context_management={
    "edits": [
        {
            "type": "compact_20260112",
            "trigger": {"type": "input_tokens", "value": 150_000},
            "instructions": COMPACT_PROMPT,
        }
    ]
},
```

Anthropic's May 13, 2026 computer and browser use article calls this the simplest way to use a custom compaction prompt.